**I was going to point my Zoom webhook at a plain HTTP server on our internal network. That should be fine as long as I list the events, right?**

No, that endpoint would not meet the requirement. The webhook subscriptions reference in the partner-built Zoom plugin, from Anthropic's knowledge-work-plugins repository, marks two subscription settings as required. The first is `notification_endpoint_url`, which is your HTTPS endpoint and must be publicly accessible. A plain HTTP address on an internal network misses both conditions. The second is `events`, an array of the event types you want to subscribe to, such as `meeting.started` or `recording.completed`. Listing the events satisfies only one of the two settings, so you also need a public HTTPS URL.